**Blocking a user at a spend limit with custom text**

Suppose a Claude Desktop user has spent their $500 monthly allowance, and the organization's LLM gateway should stop them and point them to their manager. The gateway puts that sentence in the `message` field of a Messages API error body, gives the error the type `billing_error`, and sends the body below with the status HTTP `402`.

```json
{"type": "error", "error": {"type": "billing_error", "message": "You reached your monthly spend limit of $500. Ask your manager for an increase."}}
```